After sample inputs were added to a home-grown deployment tool, the engineer behind a server maintenance agent wanted to add them everywhere. The agent runs on Claude Opus 5.6 with the Claude API, and it also uses Anthropic's bash and text editor tools.

The field in question, `input_examples`, is an optional array of valid sample inputs, and its support depends on the kind of tool. User-defined tools, where the developer writes the `name`, `description` and `input_schema`, accept it. Anthropic-schema client tools, which are declared by a date-versioned `type`, are different: some accept it and others do not.

The deployment tool can keep its examples. For each Anthropic-schema tool, the engineer should first check the `input_examples` row of the Tool definition properties table in Anthropic's tool reference, which shows the kinds of tools that take the field.